`delivery_health.traces.last_error`, on the `anthropic_telemetry_destination` resource of the Anthropic Terraform provider, is a message describing the most recent failed delivery to an OpenTelemetry destination. Examples are `temporary DNS failure`, `TLS failure`, `timeout`, `connection failure`, `invalid address`, `HTTP error (status 503)`, and `redirect (status 301)`. The message is `invalid address` both for a hostname that doesn't exist and for an address that isn't publicly routable. It never contains the endpoint's response body, a header value, a network address, or TLS details.